A chat interface that draws the screen directly from the array it sends to the API needs a filter once a refused turn changes models. The request has to retain what the refusing model wrote, while the user's view has to drop any of that text that the second model began again. The screen and the `messages` field therefore hold different content for the same turn. The rule comes from Resumable Messages, in beta on the Claude API with header `resumption-2026-10-08`, and it concerns text that precedes a `fallback` block, where the second model took over.